**I don't act on alerts I can't verify. Does Claude Security show its reasoning, or do I just get a label and a line number?**

Each finding in Claude Security (in beta on Enterprise plans) explains itself in five fields. "What Claude found" describes the issue and why it matters, and it can include a diagram of the attack path. "How the attack works" lays out how an attacker would reach and exploit it. "Why Claude believes it" gives Claude's assessment of the exploit scenario, its preconditions, and the impact. "Evidence" lists the cited files and line ranges, grouped by repository, with the branch and commit that were scanned. "How to fix" offers guidance on resolving it.